Setting `thinking.display` to `"updates"` in a Claude Messages API request fills only one of the two kinds of thinking block. Progress update blocks receive summary text, and reasoning blocks come back empty. The value is in beta and requires the header `thinking-display-updates-2026-08-18`. Like any `display` value, it returns a 400 error when the thinking type is `"disabled"` or `"between_tools"`.

```json
{
  "thinking": {"type": "adaptive", "display": "updates"}
}
```